**Chart code examples in the fsi-strip-profile skill**

The fsi-strip-profile skill belongs to the investment-banking plugin in Anthropic's anthropics/financial-services GitHub repository, and it builds strip profiles, which are dense company profile slides for pitch books. It supplies three PptxGenJS chart examples filled with sample data: a horizontal bar chart, a pie chart and a line chart. All three call `slide.addChart()` with a chart type, an array holding one series of `name`, `labels` and `values`, and an options object. The type is `pptx.charts.BAR`, `pptx.charts.PIE` or `pptx.charts.LINE`.

```javascript
slide.addChart(pptx.charts.PIE, [{
  name: 'Product Mix',
  labels: ['Footwear', 'Apparel', 'Equipment'],
  values: [68, 29, 3]
}], { x: 5.0, y: 4.1, w: 4.5, h: 3.0 });
```